For a static-site builder aimed at photographers, the designer wants an activity feed with two icons: a terminal when Claude ran a command, a pencil when it worked on a file. The developer first tries guessing the icon from keywords in Claude's text reply.

The response types already make the distinction. With current versions of the Claude API's code execution tool (`code_execution_20250825` or later), Bash commands return `bash_code_execution_result`, and file operations return types matching `text_editor_code_execution_*_result`, where the asterisk stands for a part that varies. A plain Python helper can sort them by name:

```python
def icon_for(result_type):
    if result_type == "bash_code_execution_result":
        return "terminal"
    if result_type.startswith("text_editor_code_execution_") and result_type.endswith("_result"):
        return "pencil"
    return None
```

The legacy Python-only `code_execution_20250522` used a different type, `code_execution_result`, which current versions no longer send.